An AWS admin supporting a chess-coaching app prefers tight permissions, so she wrote an exception covering only part of what Anthropic's account could do. Now the developer wants to know whether it's enough.

The exception sits in a resource control policy (RCP) that denies AWS STS actions to principals outside the organization. Customer-owned storage in Enterprise Frontier Safeguards (EFS, in beta) needs it so that Anthropic can assume your IAM roles from account `804820989669`. A narrower exception should be sufficient, but Anthropic has seen **Test setup** pass only when that whole account was exempted.

To find out, run **Test setup** in the Claude Console when connecting the bucket. A policy that still blocks Anthropic shows up as several failed checks, and the account-wide exception is the version known to have passed.